**Is there a simple mental model for the three input counters?**

*I'm learning prompt caching on the Claude API and keep mixing up the usage fields.*

Think about where each token sits relative to the cache breakpoint, the position set by `cache_control`. Tokens before the breakpoint fall into one of two groups. Those that were already cached are reads, reported as `cache_read_input_tokens`. Those being cached by this request are writes, reported as `cache_creation_input_tokens`. Everything after your last breakpoint is reported as `input_tokens`, and those tokens aren't eligible for the cache. For example, with a long document cached on an earlier call and a new question placed after the breakpoint, the document counts as reads and the question as `input_tokens`.